Railway offers sandboxes as part of its cloud for developers. In Railway's usage, a sandbox is an isolated, short-lived Linux VM (virtual machine). The company's Claude Marketplace listing names three things to run in them: agents, builds and untrusted code. Railway also claims there that a developer can create these sandboxes in seconds.